Two engineers on a screenwriting assistant disagree about why Claude Opus 5.5 loses its earlier reasoning in long drafting sessions. One points to a trimming function she read in the code. The other has compared two consecutive outgoing requests and sees a different change.

The mechanism is preserved thinking. On models that have it, each `thinking` block's `signature` records the `system` prompt, the `tools` and the messages before it, and an edit to any of those invalidates the later blocks.

Three sources of evidence reveal such edits, and they rank by strength:

1. The API's own diagnosis of the request.
2. A diff of consecutive request bodies.
3. The code of the harness, the application layer that builds requests.

His diff therefore outweighs her reading of the code, and the API's diagnosis outweighs both.